**Why did the nightly report stop?**

Oleg, on call at a regional hospital supplier, hears that the nightly stock report has not arrived for two days. He needs to know whether a teammate stopped the job on purpose or something broke.

The job is a Managed Agents deployment, a configured agent instance created with the Claude API's beta `POST /v1/deployments`. The deployment object's `paused_reason` is non-null exactly when `status` is `paused`, and null otherwise. A type of `manual` means the caller invoked the pause endpoint on the deployment. A type of `error` means a scheduled fire recorded a failed run whose error auto-pauses the deployment, and the nested `error` object gives the cause. Oleg finds this:

```json
"status": "paused",
"paused_reason": {
  "type": "error",
  "error": {"type": "environment_archived_error"}
}
```

Nobody paused it by hand. The deployment's environment, which defines its container configuration, was archived.